So that an interactive chart is complete as soon as its file opens, `isAnimationActive: false` stays set on the Recharts series:

```javascript
e(R.Line, { dataKey: "y", stroke: "ACCENT", strokeWidth: 2.4,
            dot: false, isAnimationActive: false })
```

Here `e` is `React.createElement`, `R` is `window.Recharts`, and `"ACCENT"` is a placeholder to replace with a real theme color. No JSX or build step is involved. The component mounts through `ReactDOM.createRoot(document.getElementById("root")).render(...)` and is handed to the chartkit function `ck.write_html`. These conventions come from the graphing skill in the claude-tag-data-viz plugin of anthropics/claude-tag-plugins.